**Q: I don't have an Anthropic API key set up yet, so I assume there's no point starting the commerce-agents retail example until I do?**

You can start it and see a good part of it without a key. In the anthropics/commerce-agents retail example, only chat depends on `ANTHROPIC_API_KEY`. Browsing the ACME catalog on the storefront works without it, and so do the merchant portal's widgets. When you want to talk to either agent, provide `ANTHROPIC_API_KEY` in one of two places: the `.env` file at the root of the repository, or your environment.